Every night at 2 a.m., a podcast hosting company sends the previous day's transcripts to the Claude API for chapter titles and topic tags. The results appear in a dashboard that producers open the next morning. A new engineer notices that the job takes a long time and starts looking for ways to shave seconds off each call.

Those seconds buy nothing here. Latency optimization shortens the time that someone waits for a completed task, and nobody is waiting on this job. The `/claude-api latency-optimize` workflow says so when it finds traffic of this kind, and it points to two other things: the `/claude-api cost-optimize` subcommand, which takes cost as the goal, and Batch Processing. The engineer should run `/claude-api cost-optimize` on the tagging job and read the Batch Processing documentation, leaving latency work for requests where a person is waiting.